During code review, a teammate flags a function in a marina's berth-assignment agent: it deletes an early screen capture from the conversation and leaves everything else untouched. The agent uses Claude's computer use tool on a model with preserved thinking.

The flag is justified. On such a model, removing a screenshot invalidates every later thinking block already in the history, and a request that still includes those blocks can get a 400 error. On-demand compaction (beta) is the preferred way to shorten the history.

If the marina's team can't use compaction and has to prune, it removes several screenshots at a time and drops the invalid blocks as well. The Claude API can drop them through the `"drop_block"` setting with the `thinking-binding-controls-2026-08-01` beta header and adaptive thinking. There is a trade-off to plan for: Claude continues without the dropped reasoning, which can cost more output tokens.